**Getting several bids into one side-by-side view**

Someone who holds several competing offers and wants them lined up in a single spreadsheet needs to supply two things: the proposal files and a statement of what the decision depends on. From those inputs, every proposal can be read in full, its prices and terms pulled out, and the meaningful differences identified. Claude does this work when the proposals are uploaded to a chat, and it returns a side-by-side comparison spreadsheet built around the stated priorities.